**A shortened description after a plugin upload**

A plugin description that ends at exactly 500 characters, or a display name that ends at 64, may have been taken from skill frontmatter. The Plugins API (Claude Enterprise) does this when a top-level `SKILL.md` declares plugin components, for example under `mcpServers`. It cuts `description` to 500 characters, turns `name` into `displayName` cut to 64, and also merges `version` and `license`. Setting any of these in `plugin.json` keeps that file's value in the manifest.